A developer at a construction firm maintains a Claude-based tool that summarizes site reports. The firm was approved through one application that covers two offerings, so he asks the legal team to reserve time for two separate agreements. He then can't find a second one.

There is no second agreement to find. On Claude Platform, a single set of terms applies to both Enterprise Frontier Safeguards (EFS, in beta) and Enterprise Data Controls. The firm has to accept that set to use either one, including when it wants Enterprise Data Controls alone.

In the Verification Portal, Anthropic's site for applying to programs, he follows the **Enterprise Frontier Safeguards** setup prompts until the terms appear. There he confirms the program requirements and accepts the terms. The requirements can take time to meet, and the firm can't undo the acceptance itself, so the legal review belongs before that click.